# Questions and answers before trying the docker-memory demo

**What does it do?**
The demo at `managed-agents/self-hosted-sandboxes/docker-memory` in Anthropic's claude-quickstarts repository runs managed-agent sessions on your own hardware, with a memory store that persists across them. Your host uses the `ant` CLI to poll a self-hosted environment and launches one Docker container for each session it claims.

**What has to be installed?**
Docker, `jq`, and version 2.0 or later of the `ant` CLI, available with `brew install anthropics/tap/ant`. For authentication, either run `ant auth login` once or have `ANTHROPIC_API_KEY` exported in your shell.

**Is Python required on the host?**
No. The SDK lives in the container image.

**What is done only once?**
Running `ant apply .` in the demo directory creates the memory store, the self-hosted environment and the agent, and records their IDs in `claude-lock.json`. Then `cp .env.example .env` creates the settings file. A key for the environment is minted in the Console under Environments, the environment, Keys, and goes into `.env` as `ANTHROPIC_ENVIRONMENT_KEY`.

**What keeps running?**
`./start.sh` does. It builds the image and then polls the environment for sessions.

**How can I tell that memory survives a container?**
Create one session whose first message is "Remember that I indent with tabs, 3 wide." After its container exits, create a second session on the same store with the message "What do you know about my preferences?" A fresh container downloads the store, and the agent answers from it.

**Can I see the stored memories without asking the agent?**
Yes. With the store's ID in `$store`, this command lists what the server holds:

```sh
ant beta:memory-stores:memories list --memory-store-id "$store" --view full
```